**Q: hi, beginner question! My Claude Managed Agents session has a workflow going plus some regular subagents. How can I tell which threads came from the workflow?**

Check `workflow_run_id` on each session thread. In Claude Managed Agents (beta), that field has a value only on threads that belong to a workflow run. On every other thread, including the primary thread and ordinary subagent threads, it is `null` (`None` in Python).

```python
for thread in client.beta.sessions.threads.list(session.id):
    if thread.workflow_run_id is not None:
        print(thread.id, thread.workflow_run_id)
```

That Python loop prints only the run threads. Other SDKs spell the field differently: `workflowRunId` in Java, `workflowRunID` in PHP, and `WorkflowRunID` in C# and Go.